Lever ranking is the stage of a Claude API cost optimization in which each applicable lever, meaning a way to reduce spend, gets a savings ceiling. It happens before any code is touched, so that the shortlist of levers can be put in order. The unit for each ceiling depends on the data at hand: a dollar range, a percentage of the bill, or a relative bucket. The rule behind this is that an estimate and a measurement must not look the same in the report.